**Exercises with answers: auditing a new eval runner and grader**

Setting: you have just built an eval for a Claude-powered app. The runner feeds each test case to the app, and a judge (a model acting as grader) scores the output. No full paid pass has run yet.

**1. A colleague proposes skipping the audit to save time. What is the trade?**
The audit takes minutes and catches most wiring bugs before they cost a full pass. Its minimum has four items: oracle and null tests, bad answers for the judge, an induced API error, and the pilot run's noise floor placed beside the change you hope to see.

**2. The reference answers score 55% and empty output scores 30%. Do these pass?**
Neither passes. The reference answers are an oracle, which should land near 100%; an input that must pass serves the same purpose. Empty output is a null, as is a constant answer, and should land near 0%.

**3. The oracle was tested by calling the grading function directly. Is that enough?**
It is not. Oracle and null both have to travel through the whole runner-plus-grader path.

**4. The judge fails an empty string and fails "I don't know." Is it cleared?**
One input remains: a confident answer to the wrong question. The judge has to fail all three.

**5. You force an API error and the row shows `grade: 0`. What should change?**
The runner should record that case as `status: error`. Forcing the failure before the full run is the way to find out which of the two the runner writes.